**Which options to pick in the AWS KMS Create key wizard**

*First time making a KMS key. I need one for customer-managed encryption on Claude Platform on AWS and the wizard asks about key type, usage and so on. What do I choose?*

Open the AWS KMS console in the key's region, go to **Customer managed keys** and click **Create key**. A key for customer-managed encryption keys (CMEK) on Claude Platform on AWS needs four settings on the Configure key step:

- **Key type:** Symmetric
- **Key usage:** Encrypt and decrypt
- **Key material origin:** KMS
- **Regionality:** Single-Region key

The last two settings sit under **Advanced options**, so check them there. Click **Next** to reach the labels step, where you give the key an **Alias**. A name such as `anthropic-cmek` works.